**Q: What's the minimal multi-agent setup in Claude Managed Agents that's still worth building?**

A two-model team is the cheapest useful shape, as built in the Claude Cookbook orchestrator-pattern notebook (Python SDK, beta API). The orchestrator is a frontier model with no tools of its own, only a `multiagent` block listing the worker. It plans the research and synthesizes the answer. The worker is a cheap model scoped to the web tools. A toolset limited to web search and page fetch looks like this:

```python
tools=[
    {
        "type": "agent_toolset_20260401",
        "default_config": {"enabled": False},
        "configs": [
            {"name": "web_search", "enabled": True},
            {"name": "web_fetch", "enabled": True},
        ],
    }
]
```

One worker type is enough, because the orchestrator's briefs run as parallel worker threads.